**Superhuman Mail in the Claude marketplace: an introduction**

Superhuman Mail is an email and calendar plugin offered in the Claude marketplace, at claude.com/marketplace/plugins/superhuman-mail. Its listing carries the description "The best email & calendar assistant for Gmail & Outlook" and an Add to Claude link.

The listing says that Superhuman Mail helps users stay on top of email, and it names three features that do this work. All three names begin with the word "Auto," and each addresses a different part of handling incoming mail.

The first, Auto Labels, is about sorting. It separates messages that need a reply from messages that are FYI, meaning mail sent only for the reader's information.

The second, Auto Drafts, is about answering. It writes draft replies in the user's own voice, and the stated purpose is to let the user respond faster.

The third, Auto Archive, is about clearing the inbox. It takes low-priority emails out of the inbox, and it does so without deleting them.

Taken together, the three features cover a simple sequence of questions about any new message. Auto Labels answers whether the message calls for a response, Auto Drafts prepares a response in the user's voice, and Auto Archive decides that a low-priority message no longer needs to sit in the inbox. Beyond these features, the listing says the plugin can be used from Claude to build workflows across Gmail, Outlook and Google Calendar.